Before a member has signed in to a connector with **Connect** in claude.ai, the proxy log of a Claude Enterprise MCP tunnel can hold a status that looks like an error but needs no fix. When you read the `request completed` lines from `mcp-proxy` (the tunnel's proxy) on a Docker Compose install, treat a `status` of `401` from that period before sign-in as expected.